Each death in a trial is reported individually under the safety plan that the clinical-trial-protocol skill (Anthropic's anthropics/healthcare repository) drafts: a participant listing with a narrative, the cause of death, its relationship to the study intervention, and when it occurred relative to the last dose. Events that made participants stop treatment are tabulated separately. A further table sorts events by MedDRA System Organ Class and Preferred Term, with relatedness and an outcome of resolved, ongoing, fatal or resolved with sequelae; that one is the serious adverse event table.